Pregnancy and breastfeeding warnings on over-the-counter medicines belong in the answer when the person who would take the medicine is pregnant or nursing. A typical warning is a line on the label advising a talk with a health professional first. For Claude API applications that call Claude Sonnet 5.6, the instruction to include such warnings is part of that model's medication dosing block, Anthropic's `<medical_guidance>` system prompt snippet, which otherwise deals with taking children's doses from the product's label.